An unfamiliar value, `claude_duet`, starts crashing the product switch in a telecom company's Claude usage archive. After adding a case for it, the developer notices the transcripts are thinner than expected.

The value is the `product_surface` for Claude Duet sessions, which the Compliance API's remote session endpoints return in beta to Claude Enterprise organizations. The messages endpoint, `/v1/compliance/apps/sessions/remote/{session_id}/messages`, gives their transcripts with some content left out. The omissions include:

* what Claude said in voice calls
* memory, internal tools, and the inputs and results of many other tools
* banners with helpline or election information
* earlier turns by Claude in a session moved over from another product

That list is not exhaustive, so the archive should label Claude Duet transcripts as partial instead of treating the gaps as export failures.